Claiming that Claude has read a request is a mistake when all that an MCP App has received is a result free of errors. Such a result may arrive while the user's agreement is still pending, and the app can't learn the user's decision from it. Since Claude acts only with that agreement, the app's view, meaning its rendered UI in Claude, has no proof at that point that the message was read. This limit applies to the error-free result of `app.sendMessage`.